# Self-test: platform packages and raw calls in the Anthropic Go SDK

Answer each item before reading its solution.

**1. Your code targets the `InvokeModel` API on Amazon Bedrock. Is `bedrock.NewMantleClient` the right function?**

No. `InvokeModel` belongs to the `bedrock-runtime` endpoint, which calls for `bedrock.WithLoadDefaultConfig(ctx)` or `bedrock.WithConfig(cfg)`. `bedrock.NewMantleClient` is for `bedrock-mantle`, and it streams over SSE. All three functions live in `github.com/anthropics/anthropic-sdk-go/v2/bedrock`.

**2. You hold a credentials value named `creds` and want Claude Models on Google Cloud (Google managed). Write the call.**

Import `github.com/anthropics/anthropic-sdk-go/v2/vertex` and use `vertex.WithCredentials(ctx, region, projectID, creds)`. The other function for this platform, `vertex.WithGoogleAuth(ctx, region, projectID)`, has no credentials argument.

**3. A Microsoft Foundry deployment signs in with Microsoft Entra ID. Which `foundry.ClientConfig` fields do you set?**

Set `AzureADTokenProvider` and `Resource`, then pass the config to `foundry.NewClient(cfg)` from `github.com/anthropics/anthropic-sdk-go/v2/foundry`.

**4. The same deployment switches to an API key. What are the choices?**

Either put `APIKey` and `Resource` on the config, or export `ANTHROPIC_FOUNDRY_API_KEY` and `ANTHROPIC_FOUNDRY_RESOURCE`.

**5. `client.Post` sends requests to undocumented endpoints. Is this use of it valid?**

```go
body := []byte(`{"my": "object"}`)
var result []byte
err := client.Post(context.Background(), "/unspecified", body, &result)
```

Yes, because `[]byte` is allowed on both sides. The input could instead be an `io.Reader`, a value serializable by `encoding/json`, or one of the library's "...Params" structs. The output could instead be an `*http.Response`, a value deserializable by `encoding/json`, or one of the library's models.